The egress check script verifies the runner egress rule for Claude Code's self-hosted Agent Proxy, which is in public beta. That rule limits what self-hosted runners can reach, whether it is the nftables form on a Linux VM or the NetworkPolicy form on Kubernetes. Run the script after you apply the rule, after you reopen direct Anthropic API access, and after you close it again. The rule works when each line prints `PASS`.